One mistake recurs in C# code written for the Claude Message Batches API: a line such as `client.Messages.Batches.Results(batch.ID)`. The Anthropic C# SDK has no such method, so the line has to be rewritten. The fix keeps the same argument, the `ID` of the batch, and changes the method name. The rewritten code also must not assume that items follow submission order, since any order is possible. The method that does exist is `ResultsStreaming`:

```csharp
// Wrong: client.Messages.Batches.Results(batch.ID)
await foreach (var item in client.Messages.Batches.ResultsStreaming(batch.ID))
{
    // handle each item here
}
```